# Design note: laying out skills in a repository that runs Claude Agent SDK agents

**Context.** Our agents are built on the Claude Agent SDK and share several skills. A skill is a directory with a `SKILL.md` file of instructions that Claude can invoke. The agents start from different subdirectories of one repository.

**Location.** Shared skills go in `.claude/skills/` at the repository root. The SDK loads `.claude/skills/` from the directory in the `cwd` option and from every parent directory up to the repository root, so any `cwd` at or below the root reaches them. An agent's `cwd` must stay within this repository and must not sit above the directory that holds the skills it needs.

**Naming.** Claude Code comes with bundled skills named `code-review` and `verify`. A file in `.claude/commands/` that takes one of those names, for instance `.claude/commands/code-review.md`, shadows the bundled skill, and the init message's `slash_commands` array then contains the name once. We avoid both names for command files unless shadowing is intended.

**Tool approval.** For project and personal skills, tools can be approved in advance in two places: the `allowed-tools` frontmatter of the skill, or the `allowedTools` option (`allowed_tools` in Python) in the query configuration. Two exceptions limit this. When an organization turns on `allowManagedPermissionRulesOnly` in managed settings, Claude Code ignores both mechanisms. Skills synced from claude.ai follow frontmatter rules of their own.

**Verification.** When an agent fails to find a skill, the first step is to list what is on disk. The first command covers project skills and the second covers personal skills:

```bash
ls .claude/skills/*/SKILL.md
ls ~/.claude/skills/*/SKILL.md
```